A Mac with `~/Applications/Claude Code URL Handler.app`, a Linux account with `claude-code-url-handler.desktop` in `$XDG_DATA_HOME/applications` (by default `~/.local/share/applications`), and a Windows profile with `HKEY_CURRENT_USER\Software\Classes\claude-cli` all show the same thing. Each entry sits at the user level, and each is where Claude Code records the handler for `claude-cli://` deep links, the URLs that open a Claude Code terminal session.